Over several weeks, freelance developer Yuki has told Claude Code how she likes things done, such as short commit messages and small functions. She'd like those preferences to carry into new sessions without keeping a list herself.

Auto memory in Claude Code does this. It consists of learnings, like preferences, that Claude saves automatically as she works. It differs from CLAUDE.md, the markdown file where she would store project instructions herself.

Two conditions determine what a new session starts with. Auto memory has to be on, and the load has a limit: the first 200 lines or 25KB of MEMORY.md, whichever comes first, load at session start. A MEMORY.md with long lines can reach 25KB before line 200, and the load stops there. If a saved preference seems forgotten, Yuki should check whether it sits past that limit.